`MCPForecastRequest` and `MCPAlertRequest` are the tool input types of the example Rust weather server for the Model Context Protocol (MCP), built on `rmcp`. They describe the requests that MCP clients send, and each is a struct deriving `serde::Deserialize` and `JsonSchema`. The first holds `latitude` and `longitude` as `f32`. The second holds `state`, a two-letter US state code.

```rust
#[derive(serde::Deserialize, JsonSchema)]
pub struct MCPForecastRequest {
    /// Latitude of the location.
    latitude: f32,
    /// Longitude of the location.
    longitude: f32,
}

#[derive(serde::Deserialize, JsonSchema)]
pub struct MCPAlertRequest {
    /// Two-letter US state code (e.g. CA, NY).
    state: String,
}
```